**Three moments when slow-tool support costs you cached input**

Answering slow tools in the background is compatible with prompt caching on the Claude Messages API, because results that arrive later normally land after everything cached. Watch these cases:

- You add the wait tool. The `tools` list changes, so the cache is invalidated.
- A later result follows an empty or omitted response. Caching can break from the previous result onward.
- A later result comes right after a response ending at a `compaction` block. The break can start at the call's latest result before the block.

The feature is async tools, and the results sent afterward are called late results.